Marisol teaches introductory statistics at a community college. Every term she pastes a topic into an AI chat, receives generic slides, and rewrites most of them. She wants a method for producing slides, handouts and quizzes that fit together.

Claude Academy's AI Fluency for Educators course addresses this in Lesson 4, "Applying AI Fluency to learning materials and assignments." The lesson teaches educators to build the materials students work with, from lecture slides to assessments, with an AI assistant. It uses the 4D framework: Delegation, Description, Discernment and Diligence. Marisol would watch the 10-minute video, then complete an exercise estimated at 50 minutes in which she creates one or more materials. The lesson's goals include using established context for coherent development, applying systematic quality control through Discernment, and building materials that work together as an integrated learning experience.